**How do I get Claude to reason before it answers when I'm using the Go SDK?**

Set the `Thinking` field in `anthropic.MessageNewParams`, the struct you pass to `client.Messages.New` in the Anthropic Go SDK. That field enables Claude's internal reasoning. This request uses adaptive mode, where Claude decides when and how much to think:

```go
adaptive := anthropic.ThinkingConfigAdaptiveParam{Display: anthropic.ThinkingConfigAdaptiveDisplaySummarized}
params := anthropic.MessageNewParams{
    Model:     "claude-opus-5-6",
    MaxTokens: 16000,
    Thinking:  anthropic.ThinkingConfigParamUnion{OfAdaptive: &adaptive},
    Messages: []anthropic.MessageParam{
        anthropic.NewUserMessage(anthropic.NewTextBlock("How many r's in strawberry?")),
    },
}
resp, err := client.Messages.New(context.Background(), params)
```

The reasoning arrives as its own content: `resp.Content` holds one or more `ThinkingBlock` items ahead of the final `TextBlock`, so the first block isn't necessarily the answer. On Claude Opus 5.6, used here, thinking is always on, and this setting adds the summarized thinking text.